"Rank, do not conclude" is the second governing rule of the root-cause-capa skill in Claude for Manufacturing. It sets the form of the output: candidate causal chains, presented with supporting and contradicting evidence, and never a single unqualified verdict. The skill justifies the rule by holding that a confident wrong root cause is worse than a ranked list, because it closes the investigation and the fix fails.